# Five mistaken assumptions about the Claude SDK releases for API version `2026-10-21`

**"My Java interceptor runs before the version header exists."**
That described v2 of the Claude API Java SDK, where the backend added `anthropic-version` after interceptors (the hooks that can rewrite a request) had finished. The client now adds the default first. An interceptor calling `putHeader("anthropic-version", version)` ends up adding a second value, and `replaceHeaders` is the method to use.

**"`FoundryBackend.baseUrl()` only matters if I configured a base URL."**
In the new Java release it returns the address that requests are sent to. That is your configured base URL or the one built from the resource, and it ends in `/anthropic`.

**"An enum case I pass to the PHP SDK comes back as that case."**
Earlier PHP versions behaved that way. In v1, a case given to `with()` or to a setter such as `withAllowedCallers()` is kept as its value. Comparing the property with the case evaluates to false, and no exception warns you.

**"So PHP v1 needs values everywhere and sends different requests."**
It does not. Both a case and its value are still accepted as arguments, the outgoing JSON is identical, and objects created from responses are as they were. The property types had declared the value all along.

**"The new license means code changes."**
These releases of the SDKs and the `ant` CLI move from MIT to the Apache License, Version 2.0, and application code needs no edit for that. Teams that record dependency licenses should update those entries.